**AppArmor on Ubuntu is blocking bubblewrap, so Claude Code's Bash sandboxing won't start. A colleague says to just flip a sysctl. Is that the whole fix?**

The sysctl change is the second step. First add an AppArmor profile for bubblewrap that allows user namespaces. Skip that step if your managed settings set `sandbox.bwrapPath` to a path other than `/usr/bin/bwrap`. Until you remove the profile, other programs can also use bubblewrap to bypass the restriction. If Ubuntu's restriction on user namespaces still stops bubblewrap, run this and restart Claude Code:

```bash
sudo sysctl -w kernel.apparmor_restrict_unprivileged_userns=0
```

That command reaches beyond Claude Code: it disables the restriction for every program on the machine until you restart your computer.